**What did Zencoder need technically before its enterprise coding platform could cope with really large customer codebases?**

Two requirements in Anthropic's Zencoder case study bear on this. The first was fast, deep multi-repository indexing, needed to handle million-line codebases and complex microservices architectures. The second was cost-efficient access to elite LLMs (large language models), because sophisticated enterprise code included work that simpler models couldn't handle. Founder Andrew Filev summed up the aim this way: "Our goal is to provide enterprise teams with the most capable AI and cost-effective agents for complex repositories."